**Decision guide: choosing a way to reach Voyage AI models**

Voyage AI by MongoDB supplies embedding models, which convert text into vectors for tasks such as search. Developers building with Claude turn to a provider like this one because Anthropic has no embedding model of its own. Voyage AI models can be reached in several ways, and the right one depends on your language and deployment.

**Your code is in Python.** Use the official `voyageai` package, installed with `pip install -U voyageai`. Check the version if your key is a model API key created in MongoDB Atlas, since such keys require release 0.3.7 or newer.

**Your code is in TypeScript.** Voyage AI has an official TypeScript client. When pairing it with an Atlas model API key, give its `environment` option the value `https://ai.mongodb.com/v1`.

**You prefer not to use a client library.** Send HTTP requests straight to the Atlas Embedding and Reranking API. A `curl` command in a terminal is enough to get embeddings back.

**You want to deploy through AWS.** Voyage AI models are also offered on AWS Marketplace, where they are listed under MongoDB's seller profile. MongoDB's documentation gives the deployment instructions under the title "Deploy Voyage AI models using AWS Marketplace."

**You already hold a key from the Voyage AI platform.** That key did not come from Atlas, and MongoDB covers this case separately in its guide "Migrate your applications to use the Atlas Embedding and Reranking API."